A procurement officer wants Claude to shorten two supplier agreements. One arrived as a PDF, and the other is sitting in the body of an email. She wonders whether both need the same handling before her Python notebook can use them.

They do not. In the Claude Cookbook guide "Summarization with Claude" (August 7, 2024), data preparation comes before any summarizing and has three parts: extracting the text from the PDF, cleaning that text, and making it ready for input to the model. The PDF agreement goes through all three, and the result is stored in a variable named `text`. For the emailed agreement, she can skip the step, copy and paste the wording, and define `text = <text blob>` directly:

```python
text = "the pasted wording of the agreement"
```